Web fetch on the Claude API comes at no additional cost. What you pay is the standard token cost of the fetched content that becomes part of the conversation context. The risk to manage is size, because inadvertently fetching large content can consume excessive tokens. The `max_content_tokens` parameter protects against this by setting a limit, and the value should be chosen to match your use case and your budget.